**Quit Claude Desktop, don't just close the window**

Quitting Claude Desktop and reopening it speeds up delivery of an administrator's change to account blocking, provided the user on that device is signed in to the organization. A user who only closes the window hasn't done enough. The step covers edits made in the Enterprise Admin Console to either of the two settings that govern the block: the **Allowed organizations** list and the **Block other accounts after a member signs in** switch.